The dict returned by `runner.generate_tool_call_response()` in the Claude Python SDK's tool runner (beta) has the shape `{"role": "user", "content": [...]}`, where `content` lists the turn's tool results. A failed tool shows up as a block with `is_error` set. Confirm that the variable isn't `None` before reading it:

```python
for message in runner:
    tool_response = None
    if message.stop_reason == "tool_use":
        tool_response = runner.generate_tool_call_response()

    if tool_response is not None:
        for block in tool_response["content"]:
            if block.get("is_error"):
                raise RuntimeError(f"Tool failed: {json.dumps(block['content'])}")
```